"Language to Avoid" is a heading in the brand guidelines output template of Brand Voice, Tribe AI's plugin for Claude Cowork. The template belongs to the plugin's guideline-generation skill in Anthropic's knowledge-work-plugins repository. Under the heading is a numbered list titled "Anti-Patterns". Every entry quotes a phrase or pattern, says what problem it causes, and supplies a better alternative:

```
### Anti-Patterns
1. **"[Phrase/pattern]"** — Problem: [what happens], Better: "[alternative]"
```

The whole heading is left out when transcript data is unavailable.